**Q: Our only connected system finds households and runs reports but doesn't hand back positions. Will the rebalance review just do what it can?**

Not in that situation. When a portfolio system is connected but no connected system returns structured holdings, the portfolio-rebalance-review skill in Anthropic's Claude for Financial Advisors plugin tells Claude to ask for the holdings and stop. In one turn it names what it needs (each holding with quantity, market value and cost basis, plus each account's registration), offers a document-store search, then an upload or paste, and writes no review until the holdings arrive.

Among missing data sources, this is the skill's one exception to carrying on with a best pass. Drift, wash-sale coordination, the draft plan and the memo all depend on holdings.